Running a setup script twice against the same Claude Managed Agents (beta) vault yields a 409 on the second pass if the first credential is still active. A vault cannot hold two active credentials for the same MCP server address or the same environment variable name. The address field is `mcp_server_url` (Go `MCPServerURL`, C# `McpServerUrl`, PHP `mcpServerURL`, Java `mcpServerUrl`), and the variable field is `secret_name` (`SecretName` for C# and Go, `secretName` for Java and PHP).